An engineer wants to see whether one sandbox of a knitting-pattern agent can ping another, but the only pods running belong to sessions that have been executing shell scripts all morning.

Those pods aren't suitable. On Kubernetes, the ping test for self-hosted Claude Managed Agents, which shows whether the network plugin lets pings bypass network policies, calls for two running sandbox pods in which no session has run a command. This command shows the sandbox pods and their addresses:

```bash
kubectl -n cma get pods -l anthropic.com/role=sandbox -o wide
```

With fewer than two unused pods, create them: start two sessions of an agent that has no tools, and send a message to each session. List the pods again, then ping the second pod's address from the first pod's `worker` container. A report of `100% packet loss` means that pings are blocked.